# How to write a pull request description for an AI-assisted MCP contribution

The Model Context Protocol (MCP) project encourages AI tools for work such as generating code, fixing bugs and evolving features, provided the assistance is disclosed. These steps produce a pull request (PR) description that meets its AI Contribution Policy.

**1. Check whether disclosure is needed.** If any kind of AI assistance was involved, such as an agent like Claude Code or Codex, disclose it. You can skip this when the change is trivial, such as spacing or a typo fix.

**2. State the extent.** Say how far the assistance went. AI-written documentation comments and AI-generated code are different degrees of use, and the disclosure should make clear which applies. A short form works:

> This PR was written primarily by Claude Code.

A more detailed form works too:

> I consulted ChatGPT to understand the codebase but the solution was fully authored manually by myself.

The second example shows that using AI just to understand the codebase is also something to disclose.

**3. Make sure you understand the change.** You should personally know what the changes do before you submit them.

**4. Give the rationale.** Be able to explain why the change is needed and how it fits within MCP's goals.

**5. Attach evidence.** Where applicable, include test cases, scenarios or examples that demonstrate the improvement.

**6. Add your own analysis.** In your own words, describe what you tested and what you remain unsure about.

Steps 2 through 6 match the five things the project looks for in an AI-assisted contribution: clear disclosure, human understanding, clear rationale, concrete evidence and your own analysis.